A jump from 27% to 98% was the change in Claude 2.1's score when Anthropic internally reran the needle-in-a-haystack evaluation, which asks a model to retrieve a single sentence planted in a long text. Anthropic described the outcome, on December 6, 2023, as near complete fidelity across the 200K context window. The only change was to begin Claude's response with the words "Here is the most relevant sentence in the context:".